Generic AI tools and chatbots engaged just 14% of students, while 75% regularly interacted with an AI teaching assistant created as a digital twin of a professor. That comparison was reported by Anthropic in a customer case study. The assistants with the higher figure are the Claude-powered professor digital twins made by Praxis AI, a small North American education company that accesses Claude through Amazon Bedrock.